A narrow scope is a mark of quality when packaging a workflow for Claude: one workflow, aimed at one specific task that comes up repeatedly, is better than an attempt to cover everything. Add instructions that Claude can follow without ambiguity, a definition of when they apply, and examples wherever those are helpful. Together these traits describe the best custom skills, the user-made packages that give Claude specialized knowledge.